**Timeouts of Agent SDK callback hooks on PreToolUse**

An Agent SDK callback hook registered on `PreToolUse` blocks the tool call if it exceeds its timeout. `PreToolUse` is the Claude Code hook event that runs after Claude creates a tool's parameters and before the call is processed. A callback on this event has to finish within its timeout, or the tool call it was handling does not go ahead.